Ingrid maintains monitoring for a freight marketplace. Suggestions like "watch the queue more closely" cost her an afternoon to translate, yet she does not want to give an assistant the keys to her alerting tool.

The `oncall-setup` skill in Anthropic's oncall-kit repository handles both concerns in Phase 2 (Interview). First, Claude asks which alerting tool proposals should target and in what paste-ready native form: monitor JSON, Terraform, PromQL or UI steps. Prose proposals are not acceptable output, because a proposal must be something a human can install in under a minute.

Second, the team picks an install mode. In the default, Claude drafts and a human installs, and "the paste is the permission". This keeps the kit fully read-only and keeps "no write credentials to monitored systems" true without asterisks.